**Which Claude Code version signs developers in to Microsoft Foundry**

Developers who run a Claude Code version earlier than 2.1.345 must bring their own Azure credentials to use their organization's Microsoft Foundry connection, or a Microsoft Foundry key when the **Azure AI Foundry base URL** field is empty. From 2.1.345, Claude Code can handle the sign-in itself, except with a `broker` flow where browser sign-in hasn't been allowed. The feature is called in-app Entra ID sign-in, and an admin finds it in the Enterprise Admin Console on the **Connection** page, where it is **Foundry** combined with **Interactive sign-in**.